A software vendor for dance studios keeps staging and production in separate Microsoft Entra tenants. Its class-description writer runs on Azure Kubernetes Service (AKS) in both, and only production has been connected to the Claude API so far. The developer hoped staging could reuse that trust record.

It can't. In Workload Identity Federation, the record is a federation issuer, and every Entra tenant that is federated needs its own. For v2.0 tokens, the staging record looks like this:

```json
{
  "name": "azure-staging-tenant",
  "issuer_url": "https://login.microsoftonline.com/<TENANT_ID>/v2.0",
  "jwks": { "type": "discovery" },
  "max_jwt_lifetime_seconds": 7500
}
```

`<TENANT_ID>` is the staging tenant's ID. The `jwks` type is `discovery` because Entra publishes an OIDC discovery document at the tenant-specific issuer URL. The developer can type these values into the Claude Console's **Connect workload** wizard or send them to the Admin API, and they are identical either way.